Claude Fable 5's memory system, the place where it keeps lessons between runs, can be governed by this recommended prompt:

```text
Store one lesson per file with a one-line summary at the top. Record corrections and confirmed approaches alike, including why they mattered. Don't save what the repo or chat history already records; update an existing note rather than creating a duplicate; delete notes that turn out to be wrong.
```

The first two sentences set the format and contents of a note. The last sentence limits what gets saved and covers upkeep: revising existing notes and removing mistaken ones.